**Questions newcomers ask about Claude Code**

*What kind of tool is it, and where does it run?*
Claude Code is an agentic coding tool from Anthropic. It lives in the terminal that a developer works in.

*Is there a course for someone starting from scratch?*
Yes. Claude Academy's introduction to the product is called Claude Code 101. A learner comes away knowing what Claude Code is and how it works, and the course also teaches the core workflows for getting real work done with it. It therefore answers both the conceptual question of what the tool does and the practical question of how to work with it.

*How does Claude get the context it needs in Claude Code?*
Two means are available. One is the CLAUDE.md file, a file that gives Claude context. The other is the developer's own prompting habits, meaning the way requests to Claude are routinely written. A developer who suspects that Claude is missing background for a coding task has both places to look: what CLAUDE.md contains and what the prompts say.

*Which resource covers context specifically?*
Claude Academy links to "Giving Claude context" at code.claude.com, which treats CLAUDE.md and prompting habits. Someone who still needs the general picture of this terminal-based agentic tool can begin with Claude Code 101 and read about context afterward.